Current Anthropic SDKs resolve credentials in the same order as the `ant` CLI, without `ant`'s platform steps: API key, auth token, named profile, Workload Identity Federation, then the active or default profile. Older releases differ. The Python SDK before 2.0, the TypeScript SDK before 1.0 and the PHP SDK before 1.0 try the active profile before federation. TypeScript before 1.0 also tries a `default` profile ahead of federation.